`managed-agents/coding-agent` is an example in the `anthropics/terraform-provider-anthropic` repository that shows how Terraform can prepare a Managed Agents session. It renders the entire session request body as a single output called `session_request`. Print that output with:

```bash
terraform output -raw session_request
```

What the command prints can be passed to the SDK's method for creating a session. The Anthropic Terraform provider itself doesn't model sessions as resources, so that SDK call is the step that starts the session.